**Is `max_uses: 2` enough for a five-vendor comparison?**

*Claude web search tool, Messages API. I use 2 for quick lookups and planned to reuse it for a research feature.*

Probably not. `max_uses` limits how many searches can run in a single turn, and the right size depends on the question. A single-fact query typically takes 1–3 searches, so your cap of 2 sits in that range. Comparative or multientity research, such as weighing five vendors against each other, can use 10 or more.

Leave some headroom as well, because a search that fails still counts against the limit. A larger cap for the research feature might look like this:

```json
{"type": "web_search_20250305", "name": "web_search", "max_uses": 12}
```